**Q: If my agent was allowed to receive an incident event over MCP, doesn't that imply it's allowed to call tools to deal with the incident?**

That's a mistaken assumption. In the MCP Events extension (SEP-3415, created 2026-10-05), receipt of an event does NOT constitute authorization to act. Being delivered an event grants no privilege. Whatever the agent does in response, such as calling a tool, goes through normal MCP authorization. The SEP treats this action-time authorization as separate from the permission check at subscribe time and the periodic re-verification at delivery time, which govern only whether the events get delivered.